External audiences and the public may receive insights from Anthropic on how its AI systems are used, in aggregate and privacy-preserving form. So that a shared finding does not give away one person's specific usage patterns, every insight has to reflect a meaningfully diverse set of users and inputs. That requirement is enforced by the aggregation thresholds in Clio, Anthropic's system for analyzing usage while protecting privacy.